A developer's dependency upgrade agent keeps two request builders, one for quick answers and one for deep work, each with its own system prompt. The two versions keep drifting apart.

The orchestration-mode example for the Claude API (Python SDK) needs one call shape, whether its thorough fan-out mode is on or off:

```python
with client.messages.stream(
    model=self.model,
    max_tokens=64000,
    system=SYSTEM_PROMPT,
    output_config={"effort": EFFORT},
    tools=[WORKFLOW_TOOL, BASH_TOOL],
    messages=self.messages,
    timeout=REQUEST_TIMEOUT_SECONDS,
) as stream:
    response = stream.get_final_message()
```

The model is `claude-opus-5-6`, `EFFORT` is `"xhigh"`, and `REQUEST_TIMEOUT_SECONDS` is 600. Setting effort at the top level of the request needs no beta header. `WORKFLOW_TOOL` defines the application's subagent fan-out tool, and `BASH_TOOL` defines the shell tool. The top-level `system` prompt stays static all session, keeping the cached prefix intact. Mode changes travel as mid-conversation system messages inside `messages`, on models and platforms that support them.